A six-pillar enablement roadmap, phased across a full year, with deliverables on timelines and a sequence running from foundation to scale to optimization, came back from one request at HubSpot. The request set out quarterly goals, monthly milestones and an emphasis on user engagement across AI tools, supported by details of team structure, adoption data and governance needs. Lead Program Manager Maggie Flinn, who made it in Claude Cowork, said structure of this kind saves the most time, since sequencing parallel workstreams would normally take her hours.